**Full JSON Schema with the `@tool` decorator**

The `@tool` decorator in the Python Claude Agent SDK, which defines a custom tool that Claude can call, accepts two forms of input schema. One is a dict mapping names to types, such as `{"latitude": float}`. The other is a full JSON Schema dict, passed directly in the same position. Choose the full JSON Schema form when a tool needs enums, ranges, optional fields, or nested objects.